# Code review: a `loop.md` that tries to be a scheduler

A pull request adds this `.claude/loop.md`, the file that supplies the default prompt when Claude Code's `/loop` runs without one:

```markdown
Every 5 minutes: check the deploy.
Every 15 minutes: handle PR review comments, failed CI and merge conflicts.
```

**Comment 1: these lines won't become two tasks.** The file is one default prompt. Schedule the deploy check alongside it with `/loop <prompt>`, or ask Claude directly:

```text
/loop 5m check the deploy
```

**Comment 2: the second line may not need a file.** Claude Code's built-in maintenance prompt, which `loop.md` replaces, already covers it. Each iteration first continues unfinished work from the conversation, then tends the current branch's pull request (review comments, failed CI runs, merge conflicts), and runs cleanup passes like bug hunts or simplification when nothing else is pending. Runs go through the session's permission checks before pushing or deleting anything.

**Comment 3: set the cadence on the command line.** `/loop 15m` runs the default prompt on a fixed schedule, while bare `/loop` lets Claude choose the interval. On Amazon Bedrock, Claude Platform on AWS, Google Cloud's Agent Platform and Microsoft Foundry, or with feature-flag fetching off, dynamic intervals and the maintenance prompt need Claude Code v2.1.248 or later.

**Comment 4: if you keep the file, keep it short.** Content beyond 25,000 bytes is cut off. Edits are picked up on the next iteration, so the wording can be tuned while a loop is running.